**Q: I figured shared screens in the Zoom Video SDK would come through as fairly small frames, so I don't need to think about how much work I do per frame. Is that a safe assumption?**

No. The Zoom plugin's Video SDK screen-share guide for Windows, in the `anthropics/knowledge-work-plugins` repository, warns that raw share frames can be large, and it names 1080p and 4K. It gives two ways to cope: process each frame efficiently, or queue it for asynchronous processing. The warning appears as a comment inside `onRawDataFrameReceived`, the callback that hands your app each raw frame as a `YUVRawDataI420*`:

```cpp
void onRawDataFrameReceived(YUVRawDataI420* data) override {
    if (!data) return;

    // Share frames can be large (1080p, 4K)
    // Process efficiently or queue for async processing
}
```